A hobbyist named Yuki builds a recipe-formatting plugin for Claude Code in the evenings. Halfway through testing it, her plan's allowance runs out, and starting the whole test suite again straight away produces more zeros.

With `claude plugin eval`, every eval run and every judge grader (a second model judging the reply against a rubric) is a real model call on her account. Runs that end with a usage-limit or rate-limit error score 0 without grading in v2.1.299 and later, and the command exits non-zero.

Yuki should wait until the limit resets and then re-run the suite. If she needs to stay under the limit, she has two ways to shrink the job. A `--case` filter narrows the suite to matching cases, and `--runs 1` keeps the number of runs down:

```bash
claude plugin eval . --runs 1
```